**I got `model_context_window_exceeded`. Did I size my request wrong?**

*New here. I set a large `max_tokens` on the Claude Messages API without measuring my prompt, and this came back. Should I have done the math first?*

There's no need. This stop reason is what lets you request the most output possible without calculating input size. It arrives on a successful response, not as an HTTP error, and it means that the response filled the model's context window. Claude generated the maximum number of tokens that the window left room for, given your input.

The answer ended for lack of room, so treat it as truncated, for instance by appending a notice for the reader. Requests that enable Resumable Messages (beta) handle this stop reason through that feature's steps.